`linked_billing_required` is one of the endpoint-specific error codes of Create a Message Batch, the Claude API method at `POST /v1/messages/batches` that sends multiple Messages API requests as one batch. It comes with HTTP status 403. The string is the value of `error.details.error_code` in the response body, so a client reads that field to detect it.